A safari and island-holiday operator in Nairobi works with guides in Tanzania, Uganda and Rwanda and with beach lodges in Seychelles and Mauritius. The owner writes every guest itinerary herself with an AI assistant and forwards it, not knowing whether her partners could use the same tool locally.

Each of those countries, and Kenya itself, is a place where Claude can be accessed. Claude's supported locations in Central and East Africa are Burundi, Cameroon, Chad, Comoros, Congo (Brazzaville), Djibouti, Equatorial Guinea, Gabon, Kenya, Madagascar, Mauritius, Rwanda, São Tomé and Príncipe, Seychelles, Tanzania and Uganda. The Congo entry is written specifically as "Congo (Brazzaville)". Before recommending Claude to a new partner elsewhere, she can look for that country in the Claude Help Center article "Where can I access Claude?".